No text-only page and no chart-only page: that is the layout rule for the thesis and risks pages of an equity research initiation report, where writing and graphics should share every page and 2-3 charts are woven through the prose. It applies to pages 3-5, headed Investment Thesis & Risks, in the Equity Research Initiation Report Template of the initiating-coverage skill, which Anthropic publishes in the anthropics/financial-services repository.